**I'm new to administering Claude. What do I need in hand before I start hooking it up to Google Workspace login?**

Check three things before setting up Google Workspace single sign-on (SSO) for Claude:

- **Your role in Claude.** On a Team or Enterprise plan you need to be an Owner or Primary Owner. In a Console organization you need the Admin role.
- **Your role in Google.** You need Google Workspace Super Admin access.
- **Your domain.** It must already be verified in your Claude organization's settings.

If you're setting this up for a Console organization, that organization also needs a parent organization.